**We're still on a 1.x release of Anthropic's Java SDK. Which version first brought the Files API and Claude 4?**

Both arrived in anthropic-sdk-java 2.0.0, released on 2025-05-22. That release added the Claude 4 models, the Files API, the code execution tool and the MCP (Model Context Protocol) connector. On the client side, it allowed some params to be provided positionally.

Plan for some migration work when you upgrade from 1.x, because 2.0.0 was a breaking release. It changed some class names, moved auto pagination to the shared `AutoPager` and `AutoPagerAsync` types under the `core` package, and replaced `getNextPage` and `getNextPageParams` with `nextPage()` and `nextPageParams()`.